A team paying $10 / $50 per million tokens (input / output) for Claude Fable 5 can get a lower rate of $8 / $40 by migrating to Claude Fable 5.2. The move also shifts the reliable knowledge cutoff, the date through which a model's knowledge is most extensive and reliable, from January 2026 to June 2026. Context stays at 1M tokens and max output at 128K tokens. Always-on adaptive thinking carries over too, as does the Claude API effort default of `high`.